# Design note: handling the profile that Create User Profile returns

**Context.** Our service registers each end customer through the Claude API's Create User Profile endpoint, `POST /v1/user_profiles`, which is listed among the beta endpoints. We send no user-profiles beta header.

**Response shape.** Anthropic's example, sent the same way, returns `id`, `access_type`, `created_at`, `enforcement_actions`, `enforcement_status`, `external_user_details`, `metadata`, `name`, `policy_attestations`, `programs`, `type` and `updated_at`. The parser models these twelve fields.

**Decision 1: persist `id`.** The purpose of the call is to obtain the identifier that accompanies requests we make for the customer, so we store it beside the customer record.

**Decision 2: use the example as a test fixture.** Its new profile has an empty `enforcement_actions` array, an `enforcement_status` of `unrestricted`, an empty `policy_attestations` object, and identical `created_at` and `updated_at` values. We do not watch `updated_at` to detect later status changes, since changes to the statuses Anthropic reports do not always update it. We read the status itself.

**Decision 3: check Cyber Verification Program tiers individually.** `programs.cyber` holds `requirements`, `status` and `tiers`, which is keyed `a` (Specialized Access), `b` (Red Team Access) and `c` (Defense Access). The example pairs an `active` program status with three `inactive` tiers and `null` requirements, so a program-level `active` is no evidence that any tier is active. No tier implies another, and unrecognized tier keys are ignored because Anthropic may add tiers.

**Decision 4: allow `programs.efs` to be `null`.** This entry covers Enterprise Frontier Safeguards and is `null` in the example. It stays `null` unless the platform's attestation for the program is in place on the profile or the entity has applied to the program.